For months, a bakery chain's two developers have pasted terminal output into pull request comments to show how their ordering agent would change, and then one of them applied the change by hand after merging.

`ant apply`, which keeps Claude API agents and other resources in sync with repository files (CLI 1.30.0 or later), can take over both chores in CI. The recommended arrangement has one command for each stage:

```bash
# on pull requests: print the plan for reviewers
ant apply --dry-run .

# on the default branch, after merge
ant apply --yes .
```

The preview changes nothing, and the second command applies without prompting. Anthropic's example GitHub Actions workflow, `.github/workflows/ant-apply.yml`, implements the second stage only: it applies on every push to `main`. The bakery team has to add the pull request preview as a job of its own.